A test customer's approver has to be added as a test user before that customer can be linked, because an OAuth app that isn't live yet can be linked only by its test users. Linking and billing the test customer is the middle step of the work. Setting up the app comes before it, and testing and publishing the app come after. That sequence produces a Linked billing integration on Claude Platform OAuth (beta), which lets customers pay for a product's Claude usage through their own Claude organization.